**Code review: summarizing Claude API OpenTelemetry spans**

This Python helper is a team's own code. It processes span records exported from the Claude API and the Anthropic SDK, each stored as a dictionary.

```python
def summarize(span):
    attrs = span["attributes"]
    failed = span["status"] != "OK"
    on_google = attrs["gen_ai.provider.name"] == "gcp.vertex_ai"
    email = attrs["user.id"]
    return failed, on_google, email
```

**Comment 1: `failed` counts too much.** A status other than `OK` is not always a failure. Only `ERROR` means that the step failed, and unset means that it stopped without completing or failing. A stream's span lasts until the stream ends, and it stays unset when the application closes the stream first. The SDK span for `anthropic.sessions.events.stream`, a stream that never completes, is unset unless the stream fails, in which case it is `ERROR`. The API span is `OK` when the API closes a stream without a failure. Compare against `ERROR`.

**Comment 2: `on_google` misses traffic.** Direct indexing is fine here, since every span has `gen_ai.provider.name`. However, `gcp.vertex_ai` covers only Claude Models on Google Cloud (Google managed). Amazon Bedrock, including `bedrock-mantle`, reports `aws.bedrock`, and every other platform reports `anthropic`. That includes the Anthropic managed Google Cloud offering.

**Comment 3: `email` cannot work.** The Claude API drops any `user.id` that contains an email address, to protect user privacy, so emails must not be sent there. The attribute exists only when the request's W3C `baggage` header carries an end user ID. It then appears on the request's API span and the API spans under it, with an exception for turns. Use `attrs.get("user.id")` and rename the variable.